Where does an automatically written conversation summary show up in a Claude Messages API response? It sits at the very start of the assistant's content, ahead of a reply such as a `text` block beginning "Based on our conversation so far...". Code that parses the response finds the summary text in the `content` field of that opening block, whose `type` is `compaction`. Such blocks come from threshold compaction, a beta feature (header `compact-2026-01-12`) that a request opts into with a `compact_20260112` edit and that triggers when input tokens hit the configured threshold.